**Q: My Claude dream now lists a memory store ID in `outputs`. That means the result is ready to use, right?**

Not by itself. In the Claude Dreams API (beta), a dream is an asynchronous job that writes a reorganized version of a memory store, and `outputs` can name that store while the dream is still `running`. The signal to wait for is `status` equal to `completed`. That value means the dream finished and its output memory store holds the complete result.

Once you see `completed`, take the `memory_store_id` from the single item in `outputs`. With the default `create_new` output behavior, it is a new memory store. With `update_existing`, it is your input memory store. `completed` is a final status and won't change afterward.